The Enterprise Frontier Safeguards (EFS) terms do more than grant access to the beta on Claude Platform on AWS. Accepting them switches on the Compliance API, which then starts recording activity. The change covers the organization that accepts and every other eligible organization linked to its profile in the Verification Portal (portal.anthropic.com). Linking an organization to that profile at a later date can bring it the Compliance API as well.